**Removed from a group but still on its seat tier**

Bettina, a directory administrator at a forestry service, took a seasonal coordinator out of the "Field Operations" group. Days later the coordinator still held the Claude for Government seat tier mapped to that group, and Bettina assumed that the sync had stalled.

The result matches a change to directory sync in release 2026.09.29.1. A member who left a group mapped to a self-managed seat tier with no seat limit kept that seat tier until another group's mapping or an admin moved them.

The rule was stated for tiers that are both self-managed and without a seat limit, so Bettina first confirms that the Field Operations tier fits that description. To change the coordinator's tier, she can add him to a group mapped to a different tier, or have an admin move him.